**Platforms shown for Get Skill**

Get Skill (`GET /v1/skills/{skill_id}`), the beta endpoint that retrieves one skill, has example requests for four platforms:

- the Claude API, at `api.anthropic.com`
- Claude Platform on AWS
- Google Cloud (Anthropic managed)
- Microsoft Foundry

The host and the authentication differ from one platform to the next. All four curl commands include the same version header:

```bash
-H 'anthropic-version: 2026-10-21'
```